**`sessions.threads` methods**

`client.beta.sessions.threads` gives access to session threads in Claude Managed Agents (beta). Python and TypeScript expose `list`, `retrieve` and `archive` on it, and there is no delete. Each thread's events are reached through the nested `sessions.threads.events` resource, which has `list` and `stream`. Go mirrors both levels, with `Get` for retrieval and `StreamEvents` for streaming.

```
Python / TypeScript
client.beta.sessions.threads.list / retrieve / archive
client.beta.sessions.threads.events.list / stream

Go
client.Beta.Sessions.Threads.List / Get / Archive
client.Beta.Sessions.Threads.Events.List / StreamEvents
```